A doctoral advisor receives a tidy argument from a student, who says it came out of an automated run and leans on two published theorems. She asks whether she can take those citations as given. The document is the `proof.md` file written by Anthropic's math-proof plugin for Claude Code, and the plugin's README says no: read it critically. Whether it came from `/math-proof:solo` or the multi-agent `/math-proof:siege`, `proof.md` is the model's own account of the work. Any result it cites from the literature is quoted from memory. Both skills also switch Claude Code's web tools off for their run. So the advisor treats the two quoted theorems as recollections to compare against the actual papers, and reads the argument with the same care she would give any unverified draft.